**Output styles: deprecated in 2.0.30, restored in 2.0.32**

Output styles in Claude Code were deprecated in version 2.0.30. That release told users to review options in `/output-style` and to use CLAUDE.md, plugins or one of these flags instead:

```
--system-prompt-file
--system-prompt
--append-system-prompt
```

The deprecation did not last. Claude Code 2.0.32 un-deprecated output styles based on community feedback.